# Preflight checklist for the self-hosted Claude Managed Agents Compose stack

Work through these items before you start self-hosted Claude Managed Agents on a development machine with Docker Compose.

1. **Access and the release archive.** Ask your Anthropic account team for access to the download. People whose Claude Console organization has already been granted access sign in to the Claude Console and switch to that organization instead.
2. **A Claude API key.** Running the server yourself doesn't remove the need for this key, because the server makes its model calls with it. Create one in the Claude Console at https://platform.claude.com/keys/api-keys.
3. **Docker with the Compose plugin.** Install the latest version of Docker Engine. The commands use `docker compose`, with a space. The older hyphenated `docker-compose` program isn't the right tool.
4. **Two command-line tools on the machine that runs Docker.** You use `openssl` to generate the database password, the server API key and the encryption key. You use the `ant` CLI to create an agent and chat with it.
5. **Suitable hardware.** Both x86-64 and Arm work, and the host should have at least two CPUs. With fewer, add `CMA_SANDBOX_CPUS`, set to the host's CPU count, when you write the stack's `.env` file.
6. **Network access for the first start.** The initial build downloads from three places: Docker Hub, the Alpine package repositories and GitHub releases. The archive alone isn't enough for that build, so confirm that the host can reach all three.